Clearing out multiple chats together moved to a different place in Claude's new look, the beta web and desktop layout that Free, Pro, Max and Ultra accounts are receiving gradually. Begin in Library in the sidebar, and set Type to Chats. Next, click the filter icon; the option to pick there for deleting several chats is Select.